**Three Claude Tag list endpoints compared**

The beta Organization API from Anthropic lists three kinds of Claude Tag objects: Slack channels, Slack workspaces and Bundles. All three lists are ordered newest first by `created_at`.

| | List Slack Channels | List Slack Workspaces | List Bundles |
|---|---|---|---|
| Request | `GET /v1/organizations/claude_tag/slack_channels` | `GET /v1/organizations/claude_tag/slack_workspaces` | `GET /v1/organizations/claude_tag/bundles` |
| Covers | Set-up channels of one Slack workspace | Set-up workspaces the organization owns | The organization's Bundles |
| Leaves out | Channels that are not set up | Workspaces that are not set up | Bundles that Claude Tag manages for itself |
| Single lookup | `slack_channel_id` | `slack_workspace_id` | |

The channel list is not a directory of the workspace, since Slack holds the full list of a workspace's channels. Passing `slack_channel_id` as well turns the request into a lookup by Slack identifiers. In that case `data` holds the one channel, or is empty if the channel is not set up, and `limit` and `page` are ignored. The workspace lookup with `slack_workspace_id` likewise returns the workspace in `data`, or an empty `data` when it is not set up.

Slack Enterprise Grid adds an exception. List Slack Channels returns 404 for a workspace the organization owns only through a Grid until that workspace is set up. List Slack Workspaces returns 404 for a workspace of a Grid the organization has connected, again until it is set up.

Both Slack lists accept `include_inherited=true`, which fills each item's `settings` with what applies in it. Such a request fails with 503 rather than resolve against a settings level that could not be read, and its `page` cursor resumes only a request with the same `include_inherited`.